**Playlist video scopes in Zoom Video Management**

List playlist videos, Add playlist videos and Delete playlist videos are the three Zoom Video Management endpoints for the videos inside a playlist. They sit in the Videos group of the granular OAuth scopes reference in the partner-built Zoom plugin's oauth skill (anthropics/knowledge-work-plugins). Their scopes are below, and each also appears with `:admin` at the end.

```
List playlist videos     video_mgmt:read:list_playlist_videos
Add playlist videos      video_mgmt:write:playlist_videos
Delete playlist videos   video_mgmt:delete:playlist_videos
```